**I'd like to log Claude's reasoning word for word when debugging. Which response field holds it?**

No field holds it in readable form. A Messages API response returns Claude's reasoning in thinking blocks, and the `thinking` field of such a block has one of two things in it: a summary, or nothing. The raw thinking never appears there. Out of the box you get the empty version, because the text is hidden by default.

For debugging a prompt, the summary is what's available. Ask for it in the Python SDK with:

```python
thinking={"type": "adaptive", "display": "summarized"}
```

Each thinking block then carries a readable summary that you can log, and the cost is the same with or without it.